Every request succeeds in a landscape designer's planting assistant, yet the photos that its garden-survey tool returns seem to play no part in the answers. The tool is connected as an MCP tool, and the model is a Claude in Microsoft Foundry deployment hosted on Azure.

On Azure-hosted deployments, images from MCP tools are replaced with text, and no error is returned. This differs from unsupported features such as code execution or the Files API, which fail with `400 Bad Request`. Monitoring that only watches for failed calls will miss the swap, so the developer should check the deployment's hosting option and consider one hosted on Anthropic, since the replacement is listed as a limitation of Azure hosting.

Claude Code needs no manual adjustment for Azure hosting: it detects such deployments and adapts its feature set automatically.